# Version notes: which Claude Code release explains an MCP symptom

Several Model Context Protocol (MCP) behaviors in Claude Code depend on the installed version. Check the version before assuming that a server is broken.

## Description limits: v2.1.295 and v2.1.296

Claude Code cuts long server instructions and tool descriptions using two limits. The shorter one, 4,096 characters by default, covers server instructions and tools that load upfront. The longer one, 16,384 characters by default, covers tools that Claude loads on demand through tool search.

Older releases were stricter in two ways:

* Before v2.1.296, the shorter limit was 2,048 characters.
* Before v2.1.295, the shorter limit applied to every tool description, including one loaded through tool search.

A 3,000-character set of server instructions, for instance, was cut on releases before v2.1.296 and fits within the 4,096-character default.

## Skill listing: v2.1.331 and v2.1.332

MCP servers can serve skills as well as tools. On v2.1.331, a connected server's `/mcp` page may display a **Protocol** row without a **View skills** option. Moving to v2.1.332 or later is the fix, because some servers don't list skills to earlier versions.

## Connector skills: v2.1.347

On a version before v2.1.347, a claude.ai connector can show its tools and none of its skills. Update to v2.1.347 or later from the latest release channel.

Updating doesn't explain every such case. If a connector or server still shows tools without skills, ask its provider whether it serves skills to Claude Code. Anthropic keeps skills off for some connectors.